**Glossary: the controls under "Who is inspected" in Inference hooks**

These terms govern which requests a Claude Enterprise organization sends to its AI security server, the service that allows or denies them through Inference hooks.

**Limit by role.** The single switch for the whole **Who is inspected** section. Turning it on starts **Inspect** on **Everyone except excluded roles**. Turning it off and confirming removes all excluded roles, turns **Only selected roles** off, and returns to inspecting everyone.

**Exclusion list.** The roles left out of inspection, chosen in the selector labeled **Select roles to exclude**. It starts empty, and an empty list means that every governed request is inspected unless **Inspect** is **Only selected roles**. Built-in roles aren't offered; only custom roles that your organization created are.

**Excluded member.** Someone who is assigned an excluded role and is set to **Custom roles**. The exemption covers that person's interactive sessions. With **Check files** (beta) on, the file check and your size limit don't apply to that person either.

**Custom roles.** The member setting that makes an assigned role matter, in either mode. For a member set to **User** or **Owner**, an excluded role doesn't remove inspection and a selected role doesn't add it.

**Only selected roles.** The opt-in value of **Inspect**. Requests that have no member behind them, such as those made with API keys and Claude Tag conversations in Slack, are not inspected. If no member set to **Custom roles** holds a selected role, no member is inspected.

**Capability access.** A property of a custom role. Under **Only selected roles**, a role with **All capabilities** or **All generally available** counts only if you select it.

**Manage roles.** The roles admin page, where you set who holds each role.